A developer building a log parser for a patent-summary tool needs a realistic fixture of a Claude API response in which prompt reuse failed and the reason is stated. Cache diagnostics, enabled by sending `diagnostics.previous_message_id`, adds that reason as a top-level `diagnostics` field on the message, beside `usage` rather than inside it:

```json
{
  "id": "msg_01Xyz...",
  "type": "message",
  "role": "assistant",
  "content": [{ "type": "text", "text": "..." }],
  "usage": {
    "input_tokens": 42,
    "cache_read_input_tokens": 0,
    "cache_creation_input_tokens": 41850,
    "output_tokens": 210
  },
  "diagnostics": {
    "cache_miss_reason": {
      "type": "system_changed",
      "cache_missed_input_tokens": 41850
    }
  }
}
```

Nothing was read from the cache, 41850 tokens were written to it, and `system_changed` says the `system` parameter differed. The two 41850 figures match in this example, but `cache_missed_input_tokens` is an estimate from byte lengths, so the parser should not rely on equality or use it for billing.